A logistics startup has accumulated dozens of Claude keys with labels like "test2" and "mine". The engineer who maintains the route-planning service tracks them in a spreadsheet and tidies them one at a time in the Claude Console.

For a Claude Console organization, the Admin API can take over this cleanup, because it manages organization resources by code. Its reach over existing API keys is exactly three actions: read them, rename them, and change their status.

That is enough for an audit script. Reading lets the engineer rebuild the inventory and check each key's `expires_at`. Renaming replaces vague labels with meaningful ones, and status changes handle keys that should no longer be in use. Rotation still has a manual step, since the Admin API cannot create keys and the replacement comes from the Console. The script should confirm that each request removing access succeeded, because a failed one leaves the access in place.